Identity-based isolation of agent workloads is the Foundation-tier control for resource boundaries in Anthropic's guide "Zero Trust for AI agents", Foundation being the guide's minimum viable level of security. Every agent workload receives a cryptographic identity, and each service accepts connections only from callers it has explicitly named. Unnecessary east-west traffic, meaning traffic moving laterally inside the environment, is blocked. Network segmentation still backs this arrangement, but the guide treats it as a backstop and not as the primary boundary.